Findings from Claude's pull request review are ranked by severity, but on their own they neither approve nor block a PR. Branch protection still requires approval from a code owner, and the tech lead sets that human threshold. The review's check run does publish its severity counts as a machine-readable tally, which a platform engineer can read in order to gate merges on the findings.